Identical content can be removed from a Claude API conversation in two places with opposite results. If the application deletes old tool uses from its message array before sending, the history has been edited. If server-side context editing or compaction removes them, the request as sent is unchanged and no edit is registered. The mechanism behind the difference is the preserved-thinking check, a comparison of the conversation as sent, and it applies only on the models that run it.